`option.WithJSONSet()` is passed after the params argument when an Anthropic Go SDK call combines typed fields with an undocumented JSON body field. In this example the `Foo` types are made up and are not part of the Claude API. The struct supplies `ID` and `FirstName`, and the option adds `last_name` under `data`.

```go
params := FooNewParams{
	ID: "id_xxxx",
	Data: FooNewParamsData{
		FirstName: anthropic.String("John"),
	},
}
client.Foo.New(context.Background(), params, option.WithJSONSet("data.last_name", "Doe"))
```